A build engineer adds a traffic test of an MCP server to a nightly job and is puzzled twice. One night a renamed tool ends the job at once with exit code `5`. Another night many calls fail, yet the job passes.

Both outcomes are how an MCP Inspector load run works. The Inspector looks the tool up once before the clock starts, so a missing tool exits `5` instead of reporting a 100% error rate. Otherwise, a completed run exits `0` whatever its error rate, because the summary is the result. The exception is a run with a threshold, a limit that exits `10` when breached. To make failures fail the job, he sets one:

```bash
mcp-inspector --cli <server> --method tools/call --tool-name search \
  --tool-arg query=mcp --load --load-requests 1000 --load-max-error-rate 0.01
```